**Shift handover log: rerouting one customer off Enterprise Frontier Safeguards**

This illustrative log follows a platform on Claude Platform as it ends Enterprise Frontier Safeguards (EFS) for one customer. The customer holds their own bucket, has their own EFS application approved by Anthropic, and won't be served with zero data retention.

**09:10.** Began with the refusal check. Reviewed how to serve customers without EFS, because the workspace without EFS can refuse this customer's requests too once their approval ends.

**09:40.** Wrote to the customer. They hold their own bucket, so we ask before moving any traffic. Explained that the workspace without EFS won't use their bucket or key, and that its own storage, retention and Anthropic Human Review settings will apply.

**13:15.** Customer agreed.

**13:30.** Switched their requests to the workspace without EFS. A teammate proposed dropping the user profile ID from the rerouted requests as cleanup. Declined, since the ID has to keep going out with each request after the move.

**14:00.** Removed our eligibility mark from the user profile.

**14:05.** Retrieved the profile. The `programs.efs` field still shows a value.

**Note for the next shift.** That value can persist or return for this customer. Anthropic's approval of their own application is separate from our mark and doesn't end when we remove it. EFS through us ended at 13:30, when the traffic moved. The order we followed was check, ask, reroute, and the asking step is required only when the customer holds their own bucket.